**Q: I was told a Claude Code session runs out of web searches after 200 calls and that's it. Still true?**

That was the old behavior. Claude Code 2.1.290 (October 5, 2026) changed the WebSearch budget for interactive sessions so that it refills over time, at 100 calls per hour, instead of ending after 200 calls.

The environment variable `CLAUDE_CODE_WEB_SEARCH_REFILLS_PER_HOUR` sets the refill rate, and a value of 0 turns the refill off:

```
CLAUDE_CODE_WEB_SEARCH_REFILLS_PER_HOUR=0 claude
```

The change was announced for the interactive session's budget specifically.